**Q: We run Claude through Claude Platform on AWS. I assumed archiving a vault would be the usual api.anthropic.com call with an API key. Is it different?**

Both the host and the authentication change. On Claude Platform on AWS, the beta Archive a Vault request goes to `aws-external-anthropic.$AWS_REGION.api.aws`, and curl signs it with your AWS credentials through `--aws-sigv4` and `--user`. A vault is the store of credentials that agents use during sessions, and `$VAULT_ID` identifies the one to archive.

```bash
curl https://aws-external-anthropic.$AWS_REGION.api.aws/v1/vaults/$VAULT_ID/archive \
    -X POST \
    -H 'anthropic-version: 2026-10-21' \
    -H 'anthropic-beta: managed-agents-2026-04-01' \
    --aws-sigv4 "aws:amz:$AWS_REGION:aws-external-anthropic" \
    --user "$AWS_ACCESS_KEY_ID:$AWS_SECRET_ACCESS_KEY" \
    -H "x-amz-security-token: $AWS_SESSION_TOKEN" \
    -H "anthropic-workspace-id: $ANTHROPIC_AWS_WORKSPACE_ID"
```

Besides the version and beta headers, this example passes the AWS session token in `x-amz-security-token` and the workspace in `anthropic-workspace-id`.